**PreModelSwitch hook on Windows with PowerShell**

On Windows, a PreModelSwitch command hook (Claude Code v2.1.251 or later) can launch a script through `powershell.exe` before a requested model switch:

```json
{"hooks":{"PreModelSwitch":[{"matcher":"claude-opus-4-6","hooks":[{"type":"command","command":"powershell.exe","args":["-NoProfile","-ExecutionPolicy","Bypass","-File","${CLAUDE_PROJECT_DIR}/.claude/hooks/block-opus-46.ps1"]}]}]}}
```

The script, saved as `.claude/hooks/block-opus-46.ps1` in the project, exits 2 with a stderr message when the input can't be parsed or `to_model` matches `opus-4-6`. Otherwise it exits 0.

```powershell
# Exit 2 if PowerShell can't read the input.
$hookInput = $null
try { $hookInput = [Console]::In.ReadToEnd() | ConvertFrom-Json -ErrorAction Stop } catch {}
if ($null -eq $hookInput) {
  [Console]::Error.WriteLine("Blocked: can't read hook input")
  exit 2
}

if ($hookInput.to_model -match 'opus-4-6') {
  [Console]::Error.WriteLine('Opus 4.6 is retired for this project. Use a newer model.')
  exit 2
}
exit 0
```